**Where do I tell Claude that my auth server accepts client ID URLs, and does that survive a move to a production issuer?**

Client ID Metadata Document (CIMD) support, which lets Claude send an HTTPS URL as its `client_id`, is advertised in your authorization server's RFC 8414 metadata. Claude fetches that document after reading `authorization_servers` in your MCP server's protected resource metadata. Serve it at the RFC 8414 well-known path, which for the issuer in the lazy-authentication example server is `/.well-known/oauth-authorization-server`.

After a move to a real issuer, that issuer's metadata is the document Claude reads. Keep `client_id_metadata_document_supported: true` there if you want registration-free onboarding for Claude clients. Claude normally also needs `"none"` in `token_endpoint_auth_methods_supported` before it selects CIMD.